**Q: Our build pulls packages from a private registry that needs a login. How do I hand PR Steward that credential?**

Keep it in a Claude Tag bundle. Set up Claude Tag, create a bundle that holds the registry login, and then turn on that bundle for PR Steward. In a self-hosted environment, PR Steward can use a bundle only through a self-hosted Agent Proxy.

Scope the credential tightly. PR Steward works unattended and reads pull request text written by other people, and that text could steer how it uses a credential. Limit each credential to the hosts and permissions that building and testing your code requires.